**Is Notra something I can plug into Claude, or is it only a standalone product?**

You can add it to Claude. Notra has a plugin listing in the Claude Marketplace on claude.com, at https://claude.com/marketplace/plugins/notra, and the page carries an "Add to Claude" link that opens in a new tab. The listing's tagline is "Track AI search visibility", which sums up its stated focus: how a brand shows up when people search through AI assistants. Below the description, the page names the plugin's tools, such as create_geo_scan and generate_post.